**Lab notebook: replaying a request log against Claude prompt cache TTLs (Python)**

*Starting point.* An internal code-search tool calls the Claude API with a shared prefix. No `usage` data was saved, but the web server recorded when each call went out. A prompt cache entry lives for a TTL (time to live), and reading the entry refreshes it, so only the gap to the previous request matters. A gap <= TTL is a hit.

```python
def ttl_walk(timestamps, ttl):
    ordered = sorted(timestamps)
    hits = sum(1 for prev, cur in zip(ordered, ordered[1:]) if cur - prev <= ttl)
    return hits / len(ordered)

def compare(timestamps, offered_ttls):
    # offered_ttls: every cache TTL the platform offers
    return {ttl: ttl_walk(timestamps, ttl) for ttl in offered_ttls}
```

*Sample.* Ten requests give nine gaps. Measured in multiples of the shorter TTL, they are 0.1, 0.1, 0.1, 4, 0.2, 0.1, 0.1, 30 and 0.3.

*First attempt, discarded.* The mean gap is 35 / 9, about 3.9 times the TTL, which suggests that the cache would nearly always be expired. That comparison ignores burstiness: two long pauses dominate the mean while most calls arrive in clusters.

*Walk at the shorter TTL.* Seven gaps are within 1, so 7 of 10 requests hit, or 70%.

*Walk at a longer TTL.* Suppose the longer duration is at least 4 and under 30 in these units. The gap of 4 becomes a hit and the rate is 80%.

*Reading.* The 10-point difference between the two walks is the ceiling of the longer-TTL lever on this traffic. The full run should use the complete log and repeat the walk for each TTL that the platform offers.